**Do the model and goal survive when a session is reopened?**

An unfinished goal does survive: if it was still active when the Claude Code session ended, the session resumed from its transcript keeps it. The model normally stays the same as well, although some exception cases exist in which the session does not continue on its earlier model. The launch flags that carry the model forward are `--resume` and `--continue`:

```bash
claude --resume <session-id>
claude --continue
```